An organization admin on Claude Platform holds Workspace Admin in every workspace of the organization without being added to any of them. Workspaces are the divisions that separate projects, environments or teams. The automatic role is locked for as long as the person stays an organization admin: it cannot be swapped for another workspace role, and the person cannot be removed from a workspace. Altering an admin's workspace access therefore starts at the organization level, with a change to their organization role.